"Choose your identity provider" is the prompt a person sees when two or more of their domain's identity providers are offered to them. It appears after they enter their email address on claude.ai, platform.claude.com, or admin.claude.com, with one button per provider, labeled with its name. Claude Desktop and Claude Mobile show the same choice. Anyone offered only one provider goes straight to it. The prompt belongs to split domains, where one domain uses several providers, in beta for parent organizations enrolled in centralized management on Enterprise plans and Claude Platform.